A data engineer's gateway expects an extra team-identifying header on every call, including the one that lists models. He wonders whether he needs a small local proxy to add it before Claude Code's `/model` picker can show the gateway's models.

No proxy is needed. Gateway model discovery, Claude Code's opt-in startup request to `/v1/models` on an Anthropic Messages gateway, includes whatever headers `ANTHROPIC_CUSTOM_HEADERS` defines.

He should watch for name collisions. A custom header whose value is non-empty is sent in place of the built-in header with the same name, and the comparison ignores case, so a custom `authorization` replaces the built-in `Authorization`. Company sign-in is the exception: Claude Code then drops a custom `Authorization` or `x-api-key` header.

Custom headers can't be the sole credential either. If the credential exists only in `ANTHROPIC_CUSTOM_HEADERS`, Claude Code skips discovery.